**We log every `agent.custom_tool_use` event from our Bedrock agents. One agent's events carry `evaluated_permission` and another's don't. What's different between them?**

Compare their custom tool definitions. In Claude Managed Agents on Amazon Bedrock (beta), `agent.custom_tool_use` events have no `evaluated_permission` field unless at least one custom tool has a `permission_policy` set. The agent with the missing field probably has no policy on any custom tool.

To fix it, set a `permission_policy` on at least one of that agent's custom tools. The names vary by SDK. Java and PHP use `permissionPolicy` and `evaluatedPermission`, while C# and Go use `PermissionPolicy` and `EvaluatedPermission`.